A bakery owner pays for online ads every month and gets two conflicting stories: the ad platform reports one number of results, and her customer records show another. She wants to know where trustworthy figures come from, especially since she hasn't linked any of her tools.

The ad-manager skill in Anthropic's Small Business plugin has a data sources reference for these questions. The plugin lives in the anthropics/knowledge-work-plugins GitHub repository, and the file is `small-business/skills/ad-manager/reference/data_sources.md`. It covers three things: where ad performance numbers come from, how to get them without a connector (a link between Claude and another tool), and how to reconcile ad platform figures with those in a CRM, the system that tracks leads and deals. For the baker, that means she can start from a CSV export and still have both sets of numbers compared.